Response ratings in Claude for M365, Anthropic's Office add-ins, are available with a Claude account sign-in: a user can rate a response and add a comment. The comment reaches Anthropic's server, which forwards the comment's length but not its text. A typed job role gets similar handling. When a user types a job role that is not on the list, the server forwards that the user chose Other and does not forward the text.